**Misleading cards after a spend limit block**

A user who has only run out of budget might see **Invalid request** in the Code tab of Claude Desktop, or a card about credentials, sign-in, or permissions. The first comes from an LLM gateway that answered `400`, the second from one that answered `401` or `403`. These codes, and `429` too, can lead to a general error or an unrelated card, and Code's card can hide or drop what the gateway wrote. The status meant for showing a custom spend limit message is `402`.